**I noticed "makebox-horoshop-manager" in the list of what comes with the MakeBox Horoshop plugin. What does it do day to day?**

`makebox-horoshop-manager` is included in Store Manager for Horoshop by MakeBox, and the plugin's Claude marketplace listing says it runs a seller's own Horoshop (Хорошоп) online store from chat. Its described work includes reviewing the day and processing orders and tracking numbers. It also keeps prices, stock and the catalog in order, and it prepares sales and purchase lists. According to the same listing, the seller approves every change made through the plugin.